Two scheduled jobs run at a community sports league. One summarizes match reports into JSON every hour, and the other builds a JSON standings digest each Sunday with a different format. Both call Claude Opus 4.6. The hourly job starts quickly, while the Sunday job's opening request lags every week.

Cache lifetime explains the gap. Both jobs use structured outputs, where the Claude API compiles a JSON schema into a grammar. On Claude 5.5 and earlier models such as Claude Opus 4.6, compiled grammars are cached automatically for 24 hours from last use, and requests that reuse the schema in that window are much faster.

Because the clock counts from the most recent use, the hourly job keeps its grammar cached. The digest schema sits idle for a week, well past 24 hours, so it pays the compilation delay again each Sunday.